**Can I set up a Slack channel for Claude Tag first and configure it later, or must the setup call include all the config?**

You can configure it later. In the Claude Tag API (beta, Claude Enterprise only), Set Up Slack Channel accepts a `settings` object but doesn't require one. The two update operations are stricter: Update Slack Channel and Update Slack Workspace both require it. C# and Go name the object `Settings`.

A later update needs the object, but each setting inside it is optional, so this is enough:

```json
{"settings": {"instructions": "Answer in English."}}
```

Settings that you leave out of the object stay unchanged.